A data engineer is asked to copy the company's operational records so that an AI agent can be tested on real cases. The database is very large, and he doesn't know how much of it to take. Anthropic's article "Don't let infrastructure slow down your agent build" acknowledges that copying business data for agent evals can be hard in practice, especially with large data volumes and personally identifiable information (PII). Its recommendation is to keep the scope narrow at first: copy only the tables that the business process reads and writes. The engineer should then settle two questions with the owners of the data, namely how often those tables are copied and who is allowed to see the copies.